**Q: How can I limit which servers people connect to with SSH sessions in Claude Desktop's Code tab?**

Set the `sshHostAllowlist` key to a list of patterns. Claude Desktop then restricts SSH sessions, which run Claude Code on a remote machine, to hosts whose resolved hostname matches one of those patterns. The key is read from managed settings only, so putting it in user or project settings does nothing. Desktop itself reads it on the local machine. If your organization uses server-managed settings, which are pushed remotely through the admin console, set the same list in both places: there and in the managed settings on the computer.